**Q: I clicked Sign in with Google Cloud in Claude Desktop at work, and Google's page shows a checkbox about my "Anthropic-managed Claude Platform resources." Can I leave it blank?**

No, you have to select it. During in-app Google sign-in to Claude Models on Google Cloud (Anthropic managed), Google can show a checkbox labeled **See, create, edit, and delete your Anthropic-managed Claude Platform resources**. When it appears, you must select it to finish signing in.

This applies to Claude Desktop on 3P, which is Claude Desktop configured for third-party inference, when your organization uses the in-app method available in version 19.28495.1 or later. Administrators who roll out this method should tell their users about the checkbox ahead of time.